A museum educator sits down to make slides for a school visit, types a vague request, dislikes the result, and loses an hour to rewording. She wonders how to get closer to the picture in her head on the first try.

Nate Parrott, a product designer at Anthropic, addresses this in his July 24, 2026 article on Claude Design, Anthropic's beta tool for making visual work with Claude. His advice is to do the thinking before you prompt, because telling Claude what you need up front is the best and most efficient way to get matching output. He works out what he wants away from the computer. Sometimes he dictates with Claude Design's voice button. Other times he types in his phone's Notes app from the couch, or records a voice note on a walk and pastes the transcript in later.